If the backup model's reply shows no sign of the effort or thinking you configured, the cause may be silent: under the Claude API's server-side fallback beta, an unsupported value drops to the fallback model's own default without an error. The remedy is to set the field on that model's `fallbacks` entry. Should the request, with those entry settings applied, be invalid for the model, a 400 error beginning `the effective fallback request for '{entry}' is invalid` comes back, ending in a `{reason}` to follow.